After several turns of work in Claude Code, you may want to inspect what changed or go back. For an interactive view of uncommitted changes along with the diffs from each turn, type `/diff`. For returning to an earlier checkpoint, where you can restore the code, the conversation or the two together, the command is `/rewind`.